# The Zoom Plugin for Claude and Its Three Layers

The Zoom plugin is a Claude plugin for planning, building and debugging Zoom integrations. It lives at `partner-built/zoom-plugin` in Anthropic's GitHub repository anthropics/knowledge-work-plugins. Its job is to help a developer pick the right Zoom surface, give an implementation its shape, track down failures and reach the relevant Zoom references, all without reading the whole doc tree first. The contents fall into three layers.

**Slash workflows.** The top layer is a set of 15 explicit slash workflows, which are commands typed with a leading slash and implemented as skills under `skills/`. One of them, `/start`, accepts a Zoom app idea and sends the user to the right product and build path:

```text
/start Build a React app that lets customers schedule and join Zoom meetings from our product
```

**Internal routing skills.** The second layer consists of automatic routing helpers. Among them are `plan-zoom-product`, `plan-zoom-integration`, `choose-zoom-approach`, `design-mcp-workflow` and `debug-zoom-integration`. According to the plugin's README, these remain in the plugin but "are no longer part of the public slash-command surface." The README lists `start` in this group too, as well as in its table of slash workflows.

**Deep references.** The third layer is the original Zoom product-specific reference library, also kept under `skills/`. Its folders are `general`, `rest-api`, `meeting-sdk`, `video-sdk`, `webhooks`, `websockets`, `oauth` and `zoom-mcp`. The README classes them as supporting references and says that they are not the primary entry surface.